**A reviewer blocked my PR because the computer use request has no beta header. Are they right?**

It depends on the tool version. A Messages API request that uses `computer_toolset_20260801` needs no beta header. It needs this entry in `tools`, plus a user prompt that calls for desktop interaction:

```json
{"type": "computer_toolset_20260801"}
```

Any other tools in the array are optional.

Your reviewer may be thinking of the earlier `computer_20251124` version, which does require a beta header. Claude Opus 4.7, Claude Opus 4.6, Claude Sonnet 4.6 and Claude Opus 4.5 support computer use only through that version. Check which model and tool type the PR sends. If it is the toolset on a model such as `claude-opus-5-6`, the request is correct without the header.